A build engineer wrote a Claude Code mod, an add-on that contributes a command showing a dependency summary in a pane. It works at his desk. When a nightly script runs the same command through `claude -p`, the summary never appears.

He inspects the result of the mod's `$.ui.open` call, which opens the pane. `isPlaced` is `false`, and `reason` starts with `no-surface`. This means nothing is attached to draw on, which is the case in a `claude -p` run or an Agent SDK run.

The fix is to hand back text in place of a pane. From the mod's `command.run` hook, with the summary held in a variable named `text`, he writes:

```js
return { text }
```

A `reason` starting with `unasked below` is a different case, fixed by opening the pane from a command or button, or by widening the terminal.